**Teaching Claude Code a codebase's API design patterns**

When a project expects every endpoint to use RESTful names, return errors in a consistent format and validate requests, those rules can be stored as a short bulleted list in a Claude Code skill. A description tells Claude that the list concerns this codebase's API design. Because the file supplies knowledge and not a procedure, it counts as reference content. The resulting `SKILL.md`, named `api-conventions`, reads:

```yaml
---
name: api-conventions
description: API design patterns for this codebase
---

When writing API endpoints:
- Use RESTful naming conventions
- Return consistent error formats
- Include request validation
```